`OTEL_EXPORTER_OTLP_PROTOCOL`, set in a Claude apps gateway policy's `env`, decides the telemetry encoding for Claude Desktop. Desktop uses one encoding for every signal: `http/protobuf`, or `http/json` when this variable or one of its per-signal variants is set to `http/json`. Before Claude Code v2.1.261 on the gateway server, the bootstrap response set `http/json` regardless, so collectors accepting only protobuf rejected Claude Desktop's exports.

```yaml
managed:
  policies:
    - match: {}
      cli:
        env:
          OTEL_EXPORTER_OTLP_PROTOCOL: "http/json"
      desktop: {}
```